**Why the pods can still reach Anthropic directly**

Pods in a running Claude Enterprise MCP tunnel on Helm can still bypass an HTTP forward proxy that was listed under `networkPolicy.egress.mcpServers`. Closing that bypass is the second change, the one that finishes the egress policy. A tunnel client that lacks the proxy's address loses its connection once the direct route closes, so first run the check below on each gateway pod and proceed only when all of them pass. Replace `<pod>` with the pod's name, and replace `mcp-tunnel` if the install has another name.

```bash
kubectl -n mcp-tunnel exec <pod> -c tunnel-client -- \
  /tunnel-client doctor --config /etc/tunnel-client/config/tunnel-client-config.yaml
```